**Decision guide: how much of Clinical Trial Forecast to run**

Clinical Trial Forecast, the Claude Science skill from anthropics/life-sciences that estimates a trial's probability of success, leaves three choices to the user.

**Which size?** Begin with `test` to check the setup. Larger sizes take longer, and a run can last from about an hour to most of a day. Trial cards in the table are fact cards about key trials.

| Size | Trial cards | Research questions | Model rounds |
|---|---|---|---|
| `test` | 3 | 2 | 1 |
| `small` (default) | 8 | up to 8 | up to 2 |
| `medium` | 15 | up to 48 | up to 3 |
| `full` | 25 | up to 128 | up to 3 |

**Is the report needed?** If so, let the run finish and look in `outputs/deliverables/`. It holds `forecast_report.md` and `.html` with numbered sources, `forecast_claim_ledger.md` with each headline claim and its checker's verdict, and `model/` with the model's inputs, the agent-written code, results and critiques. `forecast_summary.json` gives the probability of success and its Monte Carlo error, which is how much the number moves from simulation noise alone.

If the report is unnecessary, add this line under RUN SETTINGS in the request:

```
Stop after phase: 4
```

The forecast is then `pts_overall`, the probability of technical success, in `outputs/work/project/sim/results.json`.

**One run or several?** Two runs on the same files give different numbers, so the README's advice for a decision that matters is to run the skill more than once and compare. The closing message of a run names the papers it wanted and could not find.